A checkpoint, as used by the Access Transparency transparency log (beta) on Anthropic's Compliance API, states three things in a short text document: the log's origin (its fixed identifier), the log's current size, and the root hash of the Merkle tree, which commits to every leaf (log entry). It also carries a signature from one or more of the log's signing keys. Anthropic publishes a new one whenever the log grows.